A product manager, Kwame, checks on an overnight agent run in the morning and wants to understand how the work advanced after setup and where he can see which features are finished.

The run is the Autonomous Coding Agent Demo from Anthropic's claude-quickstarts repository, which uses a two-agent pattern. After the Initializer Agent's opening session, the Coding Agent runs in sessions 2 and later. In each of those sessions it picks up where the previous session left off, implements features one by one, and marks them as passing in `feature_list.json`.

That file begins as the 200 test cases the initializer created in session 1, and it serves as the project's source of truth. Kwame can open `feature_list.json` in the project directory and see which features the Coding Agent has marked as passing so far.